When a Claude API message that points to an uploaded file worked earlier and now fails, file expiry is one cause to check. Messages that reference an expired Files API file fail. With the Anthropic C# SDK, the time in question is the `ExpiresAt` value of the file's `FileMetadata`, which follows from the `ExpiresInSeconds` value supplied when the file was uploaded.